**Choosing a base branch for work on the Anthropic Python SDK**

The right base for a change to anthropic-sdk-python depends on whether the change is hand-written work for an API feature that hasn't been released. If it is, it goes to that feature's own branch. Since such branches are force-pushed, the work is moved to the new base with `git rebase --onto <new-base> <old-base-sha>`. Otherwise the pull request is opened against the default branch. Outside the public repository, a contributor should look up its name with `gh repo view --json defaultBranchRef`; in the public repository the default branch is `main`.